Planning a busy release week, Callum intends to queue several jobs for Claude in the browser while he keeps using Claude Code as usual on his own work. He assumes that the cloud jobs draw on a separate allowance.

Anthropic's announcement of Claude Code on the web, dated October 20, 2025, said otherwise: "Cloud-based sessions share rate limits with all other Claude Code usage." Under that statement, a session run in the cloud counts against the same rate limits as the rest of his Claude Code activity.

This matters for Callum because the feature, later renamed cloud sessions, can run multiple tasks in parallel, and each of them falls under the shared limits. The statement dates from the research preview launch, and Anthropic's September 23, 2026 update directed readers to the docs for the latest information.